**Q: Why would anyone put a second `match` inside the success arm when reading Claude Message Batch results in Rust? Seems redundant.**

The two matches answer different questions. The outer one tells you that the request succeeded. The inner one looks at `stop_reason`, the field that says why the message stopped:

```rust
MessageBatchResult::Succeeded(result) => match &result.message.stop_reason {
    Some(StopReason::EndTurn) => println!("[{id}] {}", result.message.text()),
    other => eprintln!("[{id}] Stopped: {other:?}"),
},
```

Only `Some(StopReason::EndTurn)` prints the message text. The inner `other` arm catches messages that stopped for another reason, such as being refused or cut off, and logs that reason next to the request's `id` (taken from `line.custom_id`). Without the inner match, Anthropic Rust SDK code would treat those messages like finished answers.